**Does Claude work in languages other than English, or is that a beta I need to enable?**

It works now, and there is nothing to enable. Multilingual support on Claude Platform is a stable capability that is available on every model and always on in both the Messages API and Managed Agents. Claude reads input and writes output in most world languages that use standard Unicode characters, so you can send a request in your users' language and get a reply in it. Its cross-lingual performance is particularly strong on zero-shot tasks, meaning tasks where the prompt contains no worked examples. Quality does vary from one language to another, so run your own tests on the languages your product serves.